Wrapping a custom Agent Skill's files in a folder named after the Skill is no longer required when uploading to the current Claude Skills API; `SKILL.md` can be placed directly at the upload's root. The choice of layout makes no difference to the paths that get stored. The requirement for a matching top-level directory applies to requests that carry the `skills-2025-10-02` beta header.